Every test still passes after a developer at a hotel group edits her main agent's prompt, yet she suspects that requests now consume more tokens and that some take a detour through an extra agent.

The break map in Anthropic's single-agent-loop-kit lists two breaks that can follow any change and that have no task to catch them. "Cost creep" means the main agent's context fills with what a subagent kept to itself, or its prompt and tool list grow. It is watched through input tokens per task and the by-agent table in `compare.py`, the kit's comparison script. "Route drift" means an edit to the main agent's prompt or tools sends unrelated tasks through an extra agent. It is read from "Paths that changed" in `compare.py`. For both suspicions, the developer reads the comparison output instead of writing a new task.